Tropic, a Claude marketplace listing for saving money on software and AI contracts, offers 14 tools. In the listing's order, they are `get_supplier_intelligence`, `get_negotiation_playbook`, `run_price_benchmark`, `list_supplier_products`, `get_server_status`, `query_contract_documents`, `create_manual_benchmark_request`, `list_price_benchmarks`, `get_price_benchmark`, `list_contracts`, `list_expert_insights`, `list_market_insights`, `list_redundant_spend` and `get_redundant_spend`. The listing gives these tools by name only, under the heading "Tools".